**Fields of a spend limit increase request object**

A spend limit increase request object, as shown in the example 200 response of the Claude API's `GET /v1/organizations/spend_limit_increase_requests`, has ten fields: `id`, `actor`, `created_at`, `period`, `resolution`, `resolved_at`, `resolved_by`, `spend_summary`, `status` and `type`. This excerpt omits the nested `actor`, `resolved_by` and `spend_summary` objects:

```json
{
  "id": "id",
  "created_at": "2019-12-27T18:11:19.117Z",
  "period": "daily",
  "resolution": { "type": "decision" },
  "resolved_at": "2019-12-27T18:11:19.117Z",
  "status": "approved",
  "type": "spend_limit_increase_request"
}
```